**An upload-processing agent that calls an authenticated API**

Say a Claude Managed Agents (beta) agent reads files that customers upload and then has to contact an API that needs a key. A general shell backed by that key offers far more than the job requires, and text in an upload can tell the agent to use it. Give the agent a single-purpose custom tool in place of `bash`. The advice is identical for agents reading emails or support tickets. Where the shell has to stay, a person should approve every command, which is the permission policy `always_ask`.